# Walkthrough: pointing an agent at a second account on the same server

An agent built on Claude Managed Agents already works with the account `team-east` on an MCP server, using a workload authorization grant (`wag`) credential, a beta feature available by request. Now it must also serve `team-west`, which sits behind the identical URL.

**Why the issuer isn't enough.** Your issuer URL identifies your organization and is the same for both accounts. The `aud_tenant` field ("audience tenant") resolves the ambiguity: the audience is the authorization server receiving the grant, and the tenant is the account you hold there.

**Create a separate vault.** Each account gets one credential in a vault of its own. In the Python SDK:

```python
vault = client.beta.vaults.create(display_name="Team west")
print(vault.id)
```

**Add the credential.** Substitute the new vault's ID, and pass `auth` through the `--auth` flag, since some `ant` releases silently drop `scope` from standard input.

```bash
ant beta:vaults:credentials create \
  --vault-id vlt_011CZkZDLs7fYzm1hXNPeRjv \
  --display-name "Team west" \
  --auth '{type: wag, mcp_server_url: "https://mcp.example.com/mcp", scope: "tickets:read", aud_tenant: "team-west"}'
```

**Reference one vault per session.** A session uses a single credential for each server URL, so attach only the vault for the intended account. The agent then holds a token for each credential, and its sessions that use the same credential share that token.

**Prove it works.** A successful create call says nothing about the server, which isn't contacted at that point. Start a session, send a message that needs one of the server's tools, and confirm the call if approval is required. Look for the tool's output in an `agent.mcp_tool_result` event. Where the server offers logs or a dashboard, verify that the call is listed under the agent you expect.